`$environment->id` holds the identifier of a Claude Managed Agents environment just created with the Anthropic PHP SDK. The value starts with `env_`.

```php
$environment = $client->beta->environments->create(
    name: 'my-dev-env',
    config: ['type' => 'cloud', 'networking' => ['type' => 'limited', 'allow_package_managers' => true, 'allow_mcp_servers' => true]],
);
echo $environment->id; // env_...
```

The `name` is the label passed in by the developer, whereas `id` comes back on the returned object.